"Do I already have the redesigned version or not?" a retired teacher asks after comparing her Claude window with her nephew's screenshots and failing to decide.

The account menu answers the question. In Claude on the web or Claude Desktop, she clicks her initials or name in the lower left corner. If the menu shows "Back to the old look," she already has the new look, the updated layout. If it shows "Try the new look," selecting that option turns it on. Without that option, there is nothing for her to turn on.

The new look is in beta and rolling out gradually on Free, Pro, Max, and Ultra plans, so she and her nephew may see different layouts. Team and Enterprise plans don't have it.